**Why does Claude Desktop ask "continue?" when I turn on some plugins, and will it nag me every time I start working? (3P deployment)**

The question appears because a plugin that your organization didn't provide may run code on your device. Claude Desktop on third-party (3P) asks whether to continue each time you install, upload or turn on such a plugin in the app. It stays quiet in three situations: when a session starts, when a plugin updates, and for a plugin that is already on. So daily work isn't interrupted, and an update arrives without a new prompt. In Claude Desktop 20.10192.0 or later, a plugin that starts nothing on the device by itself skips the question too.